Two operators disagree about why their self-hosted Claude Managed Agents server listens on `0.0.0.0:8400` when the default address is `127.0.0.1:8400`. Each logged value carries a note of its origin, and that note settles the matter:

```text
server.addr=0.0.0.0:8400 (file)
```

The word in parentheses shows that the settings file supplied the address. Entries like this cover every setting the operators chose plus most defaults, and any secret among them shows up only as `***`. The place to read them is the server's startup log.